A user who looked for an API key or token in a Code tab transcript after updating Claude Desktop to v1.17377.1 (2026-06-30) would not see the value at first. To reveal it, the user clicked the eye icon. The cause was a change in that release, which updated the transcript to mask API keys and tokens by default.